Configured IAM policies, tool allowlists and integration settings are all respected when AWS Ops Agent and AWS Security Agent are used from Claude Code, and the connection is made to the user's existing Agent Spaces. That claim comes from the Claude marketplace listing of the plugin providing the link, AWS Agents for DevSecOps.